Kwame, a backend developer, notices that a plugin from his company's Claude Code marketplace no longer refreshes. The maintainers announced that they changed how the tool behind it gets launched, and he wonders what he has to do on his own laptop.

The plugin has a `command` source, meaning Claude Code runs a command for it. After a marketplace changes that source's `command` or its `mode`, and the user's copy of the marketplace picks up the change, an entry appears in the Errors tab of `/plugin`. The entry shows the new command and the `claude plugin update` command to run.

Kwame opens `/plugin`, reads the entry, and runs the displayed `claude plugin update` command in a terminal. Claude Code shows him the new command and asks him to accept it. Until he updates or installs the plugin again, Claude Code doesn't run the new command.